**Cognitive Services User** is an example of a role that permits inference on a Microsoft Foundry resource. In a deployment of Claude Desktop on 3P (third-party) with Microsoft Foundry that uses in-app Entra ID sign-in, the administrator must grant such a role on the resource to the people who will sign in. The grant can go to users or to groups.